Hollis keeps a shared HTTP wrapper for his team's Claude API calls and has been asked to add one that looks up published versions of Anthropic's list. He wants to know which headers this call should carry.

The call is List Eligibility Lists, `GET /v1/user_profiles/eligibility_lists`, a beta endpoint open only to platforms Anthropic has approved for it. Its documented request sends these two headers, naming the API version and the beta:

```
anthropic-version: 2026-10-21
anthropic-beta: platform-efs-attestation-2026-11-05
```

The endpoint also accepts `anthropic-workspace-id`, an optional string header. Hollis adds the version and beta values to the wrapper's configuration for this route, leaves the workspace header as an optional argument, and makes the wrapper pass the required `policy` query parameter that names the eligibility list.